Suppose a reply begins appearing, then stops partway because a safety check flagged it. The tokens sent as input and the tokens that were streamed up to the stopping point still count toward usage, and they are priced using the rates of whichever model generated them. This is how Anthropic bills a request to Claude Sonnet 5.5 or Claude Sonnet 5.6 that is blocked after Claude has started responding.